**My nightly job needs to check 250 specific files on the Claude Files API. Could I pass all the IDs to the list endpoint and page through with `limit`?**

That plan hits two rules. The list endpoint does let you check a known set of files in one request by passing file IDs as `ids[]` query parameters, but it takes up to 100 IDs per request. It also doesn't allow `ids[]` to be combined with `page` or `limit`.

An `ids[]` response is always a single page, with `next_page` set to `null`, so there is nothing to page through. For 250 files, split the IDs into three requests, for example 100, 100 and 50. IDs that don't resolve to a file in your workspace are left out of `data` without an error.